**Starting and stopping Zoom share capture as participants share**

To make raw screen share capture follow what happens in a meeting, a Zoom Meeting SDK app on Windows can tie capture to share events. The partner-built Zoom plugin in anthropics/knowledge-work-plugins wires a "started" callback to `startShareCapture()` and a "stopped" callback to `stopShareCapture()`. Both are passed to a `MeetingShareCtrlEventListener`, which is attached to the meeting's `IMeetingShareController` through `SetEvent()`. All of this wiring, preceded by a call to `initializeShareCapture()`, lives in the function `onInMeeting(IMeetingService*)`.

```cpp
void onInMeeting(IMeetingService* meetingService) {
    initializeShareCapture(meetingService);
    g_shareEventListener = new MeetingShareCtrlEventListener(
        [](unsigned int userId) { startShareCapture(); },
        []() { stopShareCapture(); }
    );
    g_shareController->SetEvent(g_shareEventListener);
}
```